**I've built backend systems for years, and my instinct when scope grows is to redesign. With a Claude support bot that's getting complex, is there anything cheaper to try first?**

Two things deserve a try before you add layers to the architecture.

Start with the prompts. Make sure you are getting the most out of them, and optimize them through prompt engineering.

Next, add more tools to the prompt. Tools give Claude access to your APIs so it can act for customers, for example by retrieving order details. The tools you add can include prompt chains. Then check whether the chatbot now delivers the functionality you need.

Your instinct still has a place, since the application architecture can evolve as a Claude support chatbot becomes more complex. Better prompts and additional tools are simply the lighter options, and they are the ones to consider first.